**Can I count on every artifact in the Claude Compliance API having a title and a type?**

No. In the `ArtifactRetrieveResponse` object, which carries the metadata for an artifact version, both `title` and `artifact_type` are defined as a string or null, so code that reads them should handle a null value.

When present, `title` is the artifact's title. The `artifact_type` field holds a MIME-like artifact type, meaning a label written in the style of a media type, and `application/vnd.ant.code` is one example. These two are the only fields of the object that are listed as nullable.